Before letting her team use an assistant for design decisions, a quality manager wants to know the order in which it works, so she can tell what each stage checks.

The `trade-study-report` skill in Claude for Manufacturing, which turns a weighted matrix of design options into a decision memo, gives its sequence as a quick start:

```
→ Load the matrix: criteria, weights, options, scores. Weights sum to 100?
→ Every option scored against every criterion? Report the gap, never impute
→ Compute weighted totals and rank
→ Run the sensitivity analysis. Always — never optional
→ Check constraint compliance separately. A violation disqualifies, never
  just lowers a score
→ Write the memo: recommendation, reasoning, what was ruled out, risks
→ Produce the scored comparison table, reviewable
```

The matrix is checked before any arithmetic happens, and the memo is written only after the sensitivity and constraint checks.